The carry-forward rule in the claude-for-manufacturing plugin's quality register record contract says that a skill updating a row keeps every field it does not own, since each update rewrites the whole row. The contract spells out two consequences. `root-cause-capa` never blanks the escape clock, the `escape_clock` field that `ncr-writeup` copies from the NCR's `notification_deadline`. In the other direction, `ncr-writeup` re-run on an NCR (nonconformance report) never blanks the 8D fields, the investigation fields such as `eight_d_step` and `leading_cause` that `root-cause-capa` adds.